A developer making a log-cleanup helper for game studios lists what Claude must do inside its sandbox: run shell commands over log files, write a script, look at it again, and fix mistakes. He plans to define one tool for commands and another for files.

One declaration in the Claude API covers both. The code execution tool runs in a sandboxed container on Anthropic's infrastructure, and it is added to the `tools` array like this:

```json
{
  "type": "code_execution_20260120",
  "name": "code_execution"
}
```

With that entry in place, Claude automatically gains access to two capabilities. `bash_code_execution` runs shell commands. `text_editor_code_execution` creates, views and edits files. The developer does not declare either one separately. For the log helper, Claude can write its script with `text_editor_code_execution` and run it with `bash_code_execution`.